A developer at a real estate startup sends commercial agreements to Claude with a generic request to shorten them. The results read well, but the brokers complain that they must reopen each agreement to find the particular terms they check on every deal.

For domain-specific documents like these, the Claude Cookbook guide "Summarization with Claude" (August 2024) recommends guided summarization, in which the prompt steers Claude toward what matters in that field and doesn't leave the request generic. The guide's own evaluation tested a guided legal summary prompt alongside a basic one. The developer can ask the brokers which items they always look for and name those items in the prompt. When testing, she should remember a problem the guide ran into: a check for required information failed often, probably because some documents did not contain that information, so the check itself needed refining.